Skills, in the anthropics/financial-services repository, are domain expertise, conventions and step-by-step methods that Claude draws on automatically when they are relevant. Each skill is authored once, inside a vertical plugin (a bundle for one financial-services area), at `plugins/vertical-plugins/<vertical>/skills/`. Agents keep their own version as well: every agent bundles a synced copy of the skills it needs under `plugins/agent-plugins/<slug>/skills/`. The vertical directory holds the authored original, and the agent directory holds the bundled copy.